"Did the first six messages get through?" wonders the developer of a film-festival scheduling tool. She launched an agent job with seven opening messages, the last one malformed, and the call returned an error. She considers resending only the seventh.

Nothing got through. In Claude Managed Agents (beta), validation of `initial_events`, the list that seeds a session at creation, is all-or-nothing. If any single event fails, the whole create request is rejected and no session is created. No partial session is waiting for the seventh message, and none needs removing.

The right recovery is to correct the bad event and repeat the create call with all seven. To work out what is wrong with it, she applies the per-event content rules of the send events endpoint, the one used to post events to an existing session, because those same rules govern each event in `initial_events`.